An IT coordinator named Priyanka has been asked to fill in a short internal summary before the events team links Claude to their Salesforce event data. Two fields remain blank: how the sign-in works, and how many tools Claude receives.

For Blackthorn Forge MCP, Blackthorn's MCP server for Salesforce events, the connection method is Salesforce OAuth 2.0 + PKCE. That answers the first field.

The second field needs more care, because Blackthorn's listing in the Claude marketplace gives two figures. The headline describes "over 100 available tools," while the body says that after connecting, Claude gets 94 tools across the event lifecycle. Those tools are grouped into reporting; events, sessions and tickets; attendees and registrations; speakers and sponsors; forms; email and audiences; and an escape hatch. Priyanka can record both numbers and note where each one appears.